`aio-diagnosis-triage` is an Agent Skill included in the AEO & AI Overview Optimizer plugin by Automations.app in the Claude marketplace. Given a specific AEO or Google AI Overview visibility problem, it prioritizes that problem as one kind of investigation: eligibility, relevance, accuracy, measurement or business outcome. The listing presents this as an alternative to guessing at ranking fixes.